A review finding should be treated as important when it is not labeled Nit, Pre-existing or Ungraded. That reading rule arrived with version 0.3.347 of the Claude Agent SDK for TypeScript, which dropped both the word Important and the emoji from the list. Code that searched for either marker needs to check the three labels in the output of `/code-review`.